**Canto's search for better agent hosting**

Canto, a digital asset management company with about 260 employees, had not settled how to host its most important agents when CEO Wain Kellum spoke with Anthropic for a "Voice of the CEO" interview. Kellum said the company was looking for better ways to host and operate mission-critical agents than running them on its own cloud infrastructure and managing them itself. He raised the point while listing what Canto was still figuring out in its move to an operating model built around agents on Claude.